A delivery dispatch dashboard parses every piece of tool data from Claude as soon as it comes off the wire. The JSON parser keeps failing on strings such as ` Francisc`.

In a Claude Messages API stream, a tool call's input arrives through `content_block_delta` events whose delta type is `input_json_delta`. The `partial_json` string in each one is only a fragment. It can be empty, and it can break in the middle of a word:

```sse
event: content_block_delta
data: {"type":"content_block_delta","index":1,"delta":{"type":"input_json_delta","partial_json":" Francisc"}}
```

One weather call produced six fragments: an empty string, then `{"location":`, ` "San`, ` Francisc`, `o,` and ` CA"}`. Concatenated in order, they give `{"location": "San Francisco, CA"}`.

To fix the dashboard, append each `partial_json` value to a buffer and parse the buffer once the block's `content_block_stop` event arrives. The SDK's streaming helpers are an alternative to accumulating by hand.